**Meeting network rules and management needs at the same time in Claude Code**

Some organizations require all outbound traffic to pass through a proxy server and also want centralized usage tracking or authentication management for their developers. Claude Code covers these needs with two different configurations that can be combined. The outbound traffic rule is met by a corporate proxy, set with `HTTPS_PROXY` or `HTTP_PROXY`. The centralized management need is met by an LLM gateway, set with a base URL variable such as `ANTHROPIC_BASE_URL`.